A support engineer at a virtual events company gets a ticket: the organizer has a fast connection, yet the embedded Zoom video on the event page still looks blurry. Bandwidth seems fine, so what else could lower the quality?

The HD Video Resolution guide in the partner-built Zoom plugin (Anthropic's knowledge-work-plugins repository) lists four factors that determine HD quality in Zoom SDKs:

- container or viewport size
- network bandwidth
- SharedArrayBuffer support in the browser
- concurrent stream limits

Container size is the one the guide marks as critical. Resolution is adjusted automatically to the size of the rendered container, meaning the page element the video is drawn in. When that element is smaller than the required dimensions, the video scales down. The engineer should therefore measure the video element on the event page, then check SharedArrayBuffer support and the number of HD streams shown at once.